A junior analyst at a family office notices that her valuation spreadsheet treats each year's cash as if it all arrived on December 31. She wants to know how to time the discounting differently.

The dcf-model skill (DCF Model Builder), part of the model-builder agent plugin in Anthropic's anthropics/financial-services GitHub repository, tells Claude to use the mid-year convention when building a discounted cash flow (DCF) model. Under this convention, cash flows are assumed to occur in the middle of each year. The discount periods therefore run 0.5, 1.5, 2.5, 3.5, 4.5 and so on. Each period goes into the discount factor formula, where WACC is the weighted average cost of capital:

```
Discount Factor = 1 / (1 + WACC)^Period
```

In her model, the first projection year takes period 0.5 and the fifth takes period 4.5.